A paralegal is told that a contract's governing law is moving to another state, and she expects to spend the afternoon hunting for every clause that the change touches.

Anthropic's Box case study reports a test of this task. A member of Box's internal team gave a real contract to the Box Agent, Box's AI agent that creates documents through Anthropic's Skills API, and asked it to show redlines (marked-up edits) for changing the governing jurisdiction from New York to California. The agent finished in 2 minutes, compared with an afternoon of manual review. Darryl Sladden, Staff Product Manager for AI at Box, said: "We just waited two minutes, and it output the entire document." He added: "It was smart enough to change not only the state, but the city and all the additional clauses that talked about court."